At a regional catering company, four event coordinators each keep private AI conversations open all day. When one of them needs a colleague's context, she copies paragraphs out of her chat and pastes them into an email, then waits for someone to paste a reply back. The operations lead, Dana, suspects there is a better arrangement but lacks a word for it.

The word is multiplayer AI, a concept taught in Claude Academy's course "Building effective human-agent teams." It describes a way of working in which a team's humans and AI agents work side by side in one shared space and draw on shared context. Its opposite, single-player AI, is what the coordinators do now: each person uses AI alone, which speeds up the individual but can wall off information. For Dana, the shift means moving requests out of four private conversations and into a space the whole team shares.